**When Zoom's URL validation of a Team Chat bot fails**

A failed URL validation of a Zoom Team Chat bot points to the response that the bot's endpoint sends back, according to the chatbot setup example of the Zoom plugin, a partner-built plugin in Anthropic's knowledge-work-plugins repository. The response needs two values: the token from Zoom's request payload, and that token's SHA-256 HMAC in hex, keyed with `ZOOM_VERIFICATION_TOKEN`. The example returns them under the names `plainToken` and `encryptedToken`:

```javascript
return res.status(200).json({
  plainToken,
  encryptedToken
});
```